**Q: Let me check that I have the order right. In the Zoom plugin's recording pipeline, my app is notified only after Zoom has processed the cloud recording, and the transcript comes last?**

Yes, that matches the flow in the Recording & Transcription guide of the partner-built Zoom plugin in Anthropic's knowledge-work-plugins repository. It has five steps:

1. The meeting ends.
2. The cloud recording processes.
3. The `recording.completed` webhook fires.
4. The app downloads the recording files through the API.
5. The app gets the transcript through the API, if transcripts are enabled.

The webhook follows processing rather than the end of the meeting itself. The last step is also conditional, because the guide marks it "if enabled".